**Fetching batch output with AWS credentials**

With an AWS region, access key ID, secret access key, session token, workspace ID and batch ID in environment variables, this command downloads a Message Batch's `.jsonl` results:

```bash
curl https://aws-external-anthropic.$AWS_REGION.api.aws/v1/messages/batches/$MESSAGE_BATCH_ID/results \
    -H 'anthropic-version: 2026-10-21' \
    --aws-sigv4 "aws:amz:$AWS_REGION:aws-external-anthropic" \
    --user "$AWS_ACCESS_KEY_ID:$AWS_SECRET_ACCESS_KEY" \
    -H "x-amz-security-token: $AWS_SESSION_TOKEN" \
    -H "anthropic-workspace-id: $ANTHROPIC_AWS_WORKSPACE_ID"
```

The region appears twice, once in the hostname and once in the signing string. This is the Claude Platform on AWS form of the Retrieve Message Batch results call.